"The parties agree to the Provider's Privacy Policy as updated from time to time" says nothing about AI, yet a vendor could add training rights through a unilateral policy update. Terms of service incorporated by reference raise the same concern. Other indirect routes include catch-all wording such as "service improvement" or "analytics", and a "usage data" definition that moves logs and telemetry outside Customer Data and its data-use restrictions. Claude looks for these under the implicit-grant step of saas-msa-review, the SaaS contract review skill in the commercial-legal plugin of Anthropic's claude-for-legal repository.